A tutoring app for programming students wants each long session to get at most five consultations with the expensive planning model. The developer's draft also deletes all earlier advice from the history once the limit is hit. The app uses the advisor tool (beta, type `advisor_20260301`) on the Claude Messages API, with an executor model consulting a stronger advisor model.

A conversation-level budget is enforced in the client. The app counts advisor calls as the session proceeds, and at the fifth it leaves the advisor tool out of `tools` on later requests. The deletion step is unnecessary: existing `advisor_tool_result` blocks can remain in the message history. One caution applies if earlier thinking blocks are sent back, since removing the tool can then return a 400 error. Setting `prefix_mismatch_behavior` to `"drop_block"` prevents that error.